Accounts, performance and saturation each have matching tools in a marketing analytics plugin for Claude. Accounts appear in `measurement_list_accounts_and_partitions`. Performance is the subject of both `measurement_get_performance_report` and `measurement_list_performance_channels_and_sources`, and saturation shows up in `measurement_get_source_saturation_curve`. All four measurement tools come with Funnel, a plugin listed in the Claude marketplace on claude.com.